**Which Eksplane skill fits the request? A decision guide**

The Eksplane plugin, listed in the Claude marketplace, includes six skills for the Eksplane AWS/EKS platform: `add-environment`, `deploy`, `onboard-app`, `review-plan`, `setup` and `try-it`. The questions below sort four of them by starting point, following the plugin's own descriptions.

**Is there no AWS account, or is the aim to evaluate?** Choose `try-it`. It puts the whole platform and a sample shop on one Linux machine or a GitHub Codespace, with no AWS account required, so that someone can practise. Demos and sandbox use belong here too.

**Is the platform to be installed from a fresh checkout?** That is the job of `setup`, which deals with account prerequisites, cluster configuration, network, bastion and private cluster.

**Does a cluster already exist and need another environment?** Use `add-environment`. The environment types it names are dev, staging, demo, test, sandbox, prod and `<name>-recovery`. It copies and fills the configuration, assigns the environment its own state keys, and finishes with a check and a preview. The words "demo" and "sandbox" appear for both this skill and `try-it`, but here they name environments on an existing cluster.

**Has someone shared a terraform plan?** Turn to `review-plan`. Before an Eksplane Terraform plan (a description of pending infrastructure changes) is applied, the skill examines what it destroys or replaces, the reasons, and the effect on workloads and data.

The two remaining skills, `onboard-app` and `deploy`, cover application onboarding and deployment.